# How to turn on a request hook for the self-hosted Agent Proxy under systemd

These steps apply to the Claude Code self-hosted Agent Proxy running on a VM as the `agent-proxy` service. The hooks folder is set with `SELF_HOSTED_AGENT_PROXY_HOOKS_DIR`, and `SELF_HOSTED_AGENT_PROXY_HOOK_TIMEOUT_SEC` limits how long one run of the request hook may take.

1. Add 15 seconds to the hook's timeout. If the result is above 30 seconds, it becomes the new `TimeoutStopSec`. A 60-second timeout yields 75, while a 10-second timeout yields 25 and requires no change.
2. Run `sudo systemctl edit agent-proxy` and put the lines under `[Service]`:

```ini
[Service]
Environment=SELF_HOSTED_AGENT_PROXY_HOOKS_DIR=/etc/agent-proxy/hooks
Environment=SELF_HOSTED_AGENT_PROXY_HOOK_TIMEOUT_SEC=60
TimeoutStopSec=75
```

3. Leave the example unit's restart, stop, and out-of-memory lines in the service.
4. Restart the proxy.

An `Environment=` line added this way carries the variable's full value and takes precedence over the same variable in the service file. It loses to an `EnvironmentFile=` file, so a variable set in such a file is changed there. Anyone who edits the service file directly runs `sudo systemctl daemon-reload` before restarting. In Kubernetes, variables are changed in the pod spec's `env` field, followed by a rollout that you wait for.

If `claude self-hosted-agent-proxy run` then exits with status 2, the proxy may be unable to use the hooks folder. The same status covers an unusable log file and any missing or invalid setting. Its message gives the variable's name without the value, for example `invalid setting: SELF_HOSTED_AGENT_PROXY_CA_FILE: required`.